`entry.models` is checked before use in Anthropic's Python examples for the Claude Rate Limits API. The expression below wraps the comma-separated model strings in parentheses when the entry has models and yields an empty string otherwise. That second branch covers entries such as the batch group, where the response has `"models": null`, so the heading line shows just the group type.

```python
client = anthropic.Anthropic()

for entry in client.organization.rate_limits.list():
    models = f" ({', '.join(entry.models)})" if entry.models else ""
    print(f"{entry.group.type}{models}")
```